**Q: I added the code execution tool to my request, so my existing tools are automatically reachable from Claude's code now, right?**

No. In the Claude API, a tool definition that has no `allowed_callers` field defaults to model-only invocation. Claude can call that tool directly, but code running in the code execution environment cannot.

Programmatic Tool Calling (PTC), where Claude writes code that calls your tools, is opt-in per tool. To make a tool callable from code, give it an `allowed_callers` list that names the code execution caller. In the Claude Cookbook tutorial of November 24, 2025 (Python, beta messages API), that looks like this:

```python
tool["allowed_callers"] = ["code_execution_20250825"]
```

Do this only for tools that are safe for programmatic or repeated execution. The others can stay on the model-only default.